Which DMCA documents get the `PRIVILEGED & CONFIDENTIAL — ATTORNEY WORK PRODUCT` header in Anthropic's ip-legal plugin depends on who receives them. Triage memos, fair-use analyses, pre-send briefs and internal drafts retain it, following the plugin config's `## Outputs` section. The notice or counter-notice delivered to the service provider's designated agent leaves it off, on the view that such a document is a statement in a statutory process and has no privilege. The rule is set by `/ip-legal:takedown` in the anthropics/claude-for-legal repository.